**Q: My support bot's system prompt has had "verify twice" and "be maximally thorough" in it forever. A colleague says lines like that can actually burn money on newer Claude models. True?**

Your colleague is right, according to Anthropic's results on its customer support benchmark. With Opus 5, the instruction "verify twice", which Anthropic calls a verification ritual, used unnecessary tokens because the model duplicated the order lookup on every refund. The phrase "be maximally thorough", an emphasis booster, turned into dozens of unneeded knowledge-base searches. Anthropic's explanation is that frontier models often take verification instructions literally, and that emphasis boosters can lead to verbosity and extra tool calls. The /claude-api prompt-audit command in Claude Code watches for both patterns.